**Letter from an agency to a new client: what we need before we start on Sign in with Claude**

Dear Mr. Okafor,

Thank you for asking us to add signing in with Claude to your booking product. Several items have to be settled on your side first.

The OAuth app that powers sign-in lives in a Claude Console organization on the first-party Claude API, `api.anthropic.com`. The claude.ai organization where your staff chat with Claude cannot hold it. You also mentioned that your engineers call Claude exclusively through a cloud platform. In that situation, a separate organization on the Claude API has to be created for the app.

Whoever creates the app needs the Admin role in that organization. During creation, this person ticks a checkbox accepting the Linked Identity Terms, which are the terms for signing in with Claude, and does so on behalf of your whole organization. Please decide who should do that.

Because your product runs on its own server, the app also needs a way to authenticate as itself. One option is a client secret generated in the Console. The other is a signed JWT issued by an identity provider such as AWS, Google Cloud, or Kubernetes. Tell us which your infrastructure team prefers.

Finally, please weigh the feature's status. Anthropic provides it as a Beta Service, meaning prerelease software covered by your agreement with Anthropic (the Commercial Terms of Service, for example) and by the Service Specific Terms. Endpoints, parameters, and behavior may change while the beta runs, and it might not be suitable for production use.

Kind regards,
Lena Marsh